The Foundation tier of Anthropic's guide "Zero Trust for AI Agents," its minimum viable security level, calls for unique cryptographic identifiers for each agent instance as the means of agent identity verification. Implementation has three parts. Each agent is assigned a persistent ID backed by cryptographic material, not just a label. The agent's lifecycle is tracked from creation through retirement. The IDs appear in all logs and access requests.